**The build step "Check the new version's scan"**

**Check the new version's scan** is where a later run of a Plugins API release pipeline starts when a content scan blocked a new build and you want to recheck it. That run skips the upload and uses the version ID you kept. Meanwhile members keep the served version, because the plugin is pinned by this stage. Any upload counts as the next build, and later builds can still go in. Once a later build is promoted, stop checking this one.